**Copy and trust folders before the import**

Order matters when bringing Code sessions and Code scheduled tasks to a new device: their folders get copied and trusted first, and the import comes afterward. Two things stay behind regardless. Session attachments have to be attached again, and on Windows any Code session or Code scheduled task that uses a folder on a mapped network drive is left out. These conditions apply to moving data with an export in Claude Desktop on third-party (3P).